**What happens between a first question and a follow-up**

After the opening user message has gone to Claude and an answer has come back, the application has two additions to make before calling again. Claude's answer joins the message list under the assistant role, and the follow-up question comes after it as a second user message. The next request then carries all three messages at once. This sequence of sending, recording the reply, adding the follow-up and sending the whole history is the multi-turn conversation flow for the Anthropic API.